**Q: My prompt generates code snippets, and I was going to start writing the scoring function right now and figure out what "good" means as I go. Any reason not to?**

Reverse the order. You need clear evaluation criteria before you implement any grader, the component that scores model output. The criteria answer the question of how you will know your prompt is producing good outputs. Claude Academy's Claude with Amazon Bedrock course suggests three example criteria for a code generation prompt:

- **Format:** the response should return only Python, JSON or regex, without explanation.
- **Valid Syntax:** the produced code should have valid syntax.
- **Task Following:** the response should directly address the user's task with accurate code.

Write down criteria like these first, then build the graders that measure them.